# Worked example: following a copied artifact to its export

Dana can view an artifact that Lee owns. She duplicates it, then saves a PDF from the page of her copy. The Compliance API feed at `GET /v1/compliance/activities` reports the two steps under different types.

**The duplication.** A `claude_artifact_duplicated` activity shows Dana as `actor`, because she created the copy. Her new artifact is in `claude_artifact_id`; she owns it, and it is independent of Lee's. Lee's artifact is in `source_claude_artifact_id` and was not modified. If `source_claude_artifact_version_id` is present and not null, it identifies the version that Dana copied.

**The export.** Saving a file from an artifact's page produces `claude_artifact_exported`. The same type covers a person exporting a Claude Docs document from its claude.ai page, a person sending a Claude Docs, Sheets or Slides file to Google Drive, and Claude or an artifact's code exporting a document through the Claude Docs connector. Dana's record has `export_format` set to `pdf`. The other possible values are `csv`, `docx`, `html`, `image`, `markdown`, `pptx`, `text`, `video`, `xlsx`, `zip` and `unspecified`, the last meaning any other format. More may be added.

**The join.** This Python code links exports to the original artifact, given a list of fetched activities:

```python
origin = {a["claude_artifact_id"]: a["source_claude_artifact_id"]
          for a in activities if a.get("type") == "claude_artifact_duplicated"}

for a in activities:
    if a.get("type") == "claude_artifact_exported":
        print(a["export_format"], origin.get(a["claude_artifact_id"]))
```

The output cannot include the artifact's title, the PDF's file name or its contents, since the export activity identifies the artifact by tagged ID and records none of those. Dana's one export may also print more than once, because an export can record several activities, and some exports by an artifact's code are never recorded.